A research group manager is estimating how many sub-agent runs her team's next attempt on a graph theory problem will use. She needs to know how often the draft gets revised after the question rounds finish.

In the siege skill of the math-proof plugin for Claude Code, revision happens in the refine step of the proof tail, and the count depends on the tail's shape. In the FULL tail it runs REFINE_STEPS times, a setting of the skill, with the steps named refine_2, refine_3, … in order. Each pass is one `math-proof-judge` sub-agent launched with the REFINE BRIEF. In the SHORT tail, used when the claims ledger holds the headline goal settled and certified by two separate verify queries, refine does not run at all. The extra revision passes are therefore spent on runs whose final goal was not both proved and checked twice during the rounds.